**Q: Okay, my client finally has an access token from the authorization server! What happens next with the MCP server?**

Send your MCP request to the MCP server with that access token. In the example authorization flow of the Model Context Protocol (MCP) specification, version 2026-07-28, this is the last exchange: the server that earlier answered your tokenless request with HTTP 401 Unauthorized now returns an MCP response. MCP communication then continues with the valid token.

One caution applies if the MCP server's metadata lists several authorization servers in `authorization_servers`. Each is independent, so your client must keep separate registration state (client credentials and tokens) per authorization server. It must not assume that credentials valid for one will be accepted by another.